The IT administrator at a logistics company has been asked to give the finance and sales teams an AI assistant in their Google files, without rolling it out to the whole company yet. He needs to know whether each person has to set it up alone.

Claude for Google Workspace, the beta add-on that puts Claude in Google Docs, Sheets and Slides, has two installation routes. A user can install Claude from the Google Workspace Marketplace. Alternatively, a Google Workspace admin can deploy it from the Google Admin console, either to the domain or to selected groups. The second route fits this request: the administrator deploys it to the finance and sales groups from the Admin console. Workspace admins can also control who installs it, so he decides which people can add it themselves.